# Handover note for an incoming MCP working group Lead

You are taking over as Lead of a working group in the Model Context Protocol (MCP) project. Several of the group's obligations bring it into contact with the project's Core Maintainers, and this note sets out what is yours to start and what is theirs to decide.

**The quarterly update.** The group writes it, and it has to address progress against deliverables, anything blocked or escalated, changes in membership, the priorities coming up, and the resources the group needs. Core Maintainers may choose to discuss it at their meeting.

**Changing the charter.** The charter is the group's governing document, and it holds the Authority and Decision Rights table. As Lead you may propose an amendment, a right that Core Maintainers also have (and Facilitators, who lead interest groups). Core Maintainers give the approval, and the charter's Changelog records the change. No charter can override the operating rules that every MCP group follows; changing those takes a Process SEP (Specification Enhancement Proposal).

**Closing the group by proposal.** You or a Core Maintainer can propose retirement, and the proposal must state its rationale. It takes effect when a Core Maintainer or a Lead Maintainer approves.

**Closing the group by circumstance.** Two further conditions retire an MCP working group. One is that all planned deliverables are complete, which matches how long a working group is meant to last. The other is that the group has gone a sustained period without active work.